Tracy AI Interviewer, Qode's plugin in the Claude marketplace, lets the host (the person who set up the interview) ask for results at any time. For each participant, the host can see whether that person completed the interview. The host can also read a summary of the participant's answers against the fields the host chose for results to report.